Learners who want to define tools, resources and prompts with MCP, work with the server inspector and implement an MCP client will find those lessons in Claude Academy's "Claude with Amazon Bedrock" course. The same set includes project setup, accessing resources and using prompts in the client. MCP stands for Model Context Protocol, which is also the name of the module, placed after "Features of Claude".